Elena's Claude Code skill starts by running a slow integration test suite so that Claude can analyze the results. On slow runs the results are missing, and Claude sees a note about a background task.

The suite is an injected command, a `` !`<command>` `` placeholder that runs before the skill reaches Claude. Each injected command is subject to the Bash tool's default timeout of 2 minutes, with two possible outcomes at the limit:

- The Bash tool moves the command to the background. The skill still renders, and the injected text reports the move, names the background task and names the file collecting the output.
- The command is one the Bash tool never auto-backgrounds. Claude Code kills it, the invocation aborts, and Claude never sees the skill content.

Elena is seeing the first outcome, so her results go to the named file. The PowerShell tool applies the same timeout, backgrounding and output-ceiling behavior.